A university's IT group graphs its security results each night. One morning a control that usually shows pass or fail lands in a gray "informational" bucket, and the developer cannot tell whether anything changed.

In security posture results from the Claude Compliance API (`GET /v1/compliance/organizations/{organization_id}/security_posture`), the `rating` `descriptive` covers three different values of `status`. The status `descriptive` belongs to an information-only control, which is reported but not rated, and whose `attestation` (recorded sign-off) is never shown. The status `not_applicable` means the control does not apply to the organization. The status `not_evaluated` means the setting could not be read, or another setting that decides whether the control applies could not be read.

The last two can occur on any kind of control. The nightly job should split the gray bucket by `status` and flag `not_evaluated` separately, since it reports a failed read.